Each draft of a coffee roaster's newsletter is filed with a small stamp: which model wrote it, when, under what identifier, and why generation stopped. The developer doubts that the stamp can still be built while sampling `claude-opus-5-6` from the same OpenAI Python SDK code.

Everything it needs is present. The Claude API's OpenAI SDK compatibility layer, aimed primarily at testing and comparing models, fully supports the response's `model`, `created`, `object` and `id`, plus `finish_reason` and `index` on the choice.

```python
import os
from openai import OpenAI

client = OpenAI(
    api_key=os.environ.get("ANTHROPIC_API_KEY"),
    base_url="https://api.anthropic.com/v1/",
)
response = client.chat.completions.create(
    model="claude-opus-5-6",
    messages=[{"role": "user", "content": "Announce our new Kenyan roast."}],
)
choice = response.choices[0]
stamp = (response.model, response.created, response.object,
         response.id, choice.finish_reason, choice.index)
```

`system_fingerprint` should stay out of the stamp, because the layer always leaves it empty.